Whether to move to quash a subpoena, and whether objections should be handled in-house or by outside counsel, are questions answered near the end of the triage memo in Anthropic's claude-for-legal litigation-legal plugin. The same two paragraphs give the overall course of action along with the posture on objecting and on producing documents. In the subpoena-triage skill's `triage.md` template they appear under the heading Recommendation.